`manual` is an alias that the Claude Code CLI accepts for the `default` permission mode, the Manual mode that asks before most file edits, shell commands, and network access. The alias works wherever you type the mode value. On the command line it looks like this:

```
claude --permission-mode manual
```

As a setting, it is written `"defaultMode": "manual"`.